**Do not fold unclassified versions into `contained`**

Code that branches on `remote` and `privileged` and sends everything else to a `contained` bucket mislabels some plugin versions. The Claude Enterprise Plugins API leaves a version unclassified if it predates the recording of components, and it may do so if a `SKILL.md` or command file was unreadable. Under current rules, a version with an unreadable file of that kind is never `contained`. It is `remote` when it declares an MCP server or CLI, and `privileged` or unclassified when it does not. The unclassified case needs its own branch, and it appears as `reach: null`.